The quality assurance lead at a small software company still runs the whole test suite on every proposed change, and he wonders how coding agents would affect that habit. Sachin Malhotra's September 14, 2026 article about Anthropic's continuous integration (CI) points to the size of the changes. He says the shape of pull requests (PRs) at Anthropic changed over time because Claude preferred smaller, more granular PRs, and that this translated into more CI jobs in a given day. Malhotra calls it "another good reason not to run every test against every PR." He argues that running everything works up to a point, after which CI gates become increasingly long, expensive and untrustworthy. Anthropic instead built a deterministic test selection service that determines which tests run on each change from past performance and package relevance.